**Decision guide: where should the gate on a risky step live?**

*Scope: Claude Managed Agents sessions with async tools (beta, header `managed-agents-2026-04-01`).* In these sessions the agent calls tools from scripts and carries on while a call waits on you, so a risky step can run ahead of its approval unless something else holds it back. Choose the gate by asking what performs the step.

**Option 1: a separate custom tool that asks a person for approval.** This is not a gate. The request waits, but the agent's other work doesn't stop, and that work can include the step the person is being asked about.

**Option 2: `always_ask` on the tool that performs the action.** The permission setting sits on the action itself, so that call doesn't start until you allow it.

**Option 3: a check in your own code that performs the action.** This fits a custom tool, where your client holds the call until you allow it. Two rules make the check trustworthy:

- Fill approval records from the approver, never from anything that the agent sends.
- Read the step's values from your own records. A refund tool, for instance, should accept only the refund's ID and look up the payee itself.

| What performs the step | Where the gate goes |
|---|---|
| A tool under a permission policy | `always_ask` on that tool |
| A custom tool run by your code | Hold the call in your client and check the approval where the step runs |

One more question applies whichever gate you choose: what else could produce the same outcome? Before you answer a waiting call, the agent can reach that call's goal in another way, so look at the other tools that could do the same thing.